Clicking approve on one of Claude's tool or permission requests grants nothing when the person clicking is a Slack guest. Restarting, muting, forking, and stopping the session are closed to guests too. What they can do is converse: Claude responds to a guest who mentions `@Claude` or who replies inside a thread Claude is already part of. These are the guest rights in Claude Tag's **New** version when **How should Claude work in channels with guests** is set to **Channel only**.